Before planning to disable thinking, or only up-front thinking, in a Claude API conversation, check how that conversation sets effort. If it raises effort for hard turns and leaves routine turns lower without breaking the cache, the two techniques might not be usable together. The feature that may conflict is per-message effort, and its documentation states which thinking settings it can be combined with.